When you write code that relays other people's requests to the Claude API, two parts of each request deserve an exact pass-through for models with preserved thinking. One is a header that names the betas in use, and the other is a thinking setting. Callers depend on them to select `"drop_block"`. Forward each just as it arrived, with nothing removed or rewritten: the header is `anthropic-beta`, and the setting is `thinking.block_binding`.